**Compliance Settings endpoints in the Claude API**

The Claude API exposes an organization's Compliance Settings at a single path, `/v1/organizations/compliance_settings`. Two operations share that path, and the HTTP method determines which one a request performs.

The first operation, Get Compliance Settings, retrieves the organization's Compliance Settings. It is a GET request:

```
GET /v1/organizations/compliance_settings
```

The second operation, Update Compliance Settings, updates them. It is a POST request to the identical path:

```
POST /v1/organizations/compliance_settings
```

A client that both reads and changes these settings therefore needs one path and two methods: GET for retrieval and POST for updates.

The Compliance Settings reference also documents an error, identified by the code `compliance_api_in_use`, whose HTTP status is 400. This error means that the Compliance API can't be disabled, because the organization has a feature that requires it. The code itself is a fixed string and does not identify the feature. That information is in the error message, which says which feature requires the Compliance API. For help with this error, Anthropic's documentation directs the organization to contact Anthropic support.